**How long is a Claude organization invite good for, and can I stretch it? Some of our hires start two months after signing.**

Organization invites managed with the Claude Admin API expire after 21 days. That period isn't configurable, so there is no way to stretch it to two months.

Time the invite to the start date. An invite sent at signing would lapse well before a hire who starts two months later could use it on day one, so schedule your onboarding automation to send it within 21 days of when the person will accept. In a Claude Console organization, inviting a member is a sensitive action that by default needs an access token with the `org:admin` scope. Delete pending invites you no longer need.